Research on the web calls for searching and for fetching pages, so a Claude Managed Agents (beta) research agent can have both abilities switched on by name. In the Python SDK, the `tools` list given to `client.beta.agents.create(...)` carries one `configs` entry for `web_search` and one for `web_fetch`, each with `"enabled": True`. Both entries belong to the `agent_toolset_20260401` toolset, shown here with an `auto` permission policy.

```python
tools=[{
    "type": "agent_toolset_20260401",
    "default_config": {"permission_policy": {"type": "auto"}},
    "configs": [{"name": n, "enabled": True} for n in ("web_fetch", "web_search")],
}]
```